Statistical verification with Claude in Claude.ai is best begun on papers from the user's own field, where expertise helps them discern what is plausible. When Claude flags an issue, domain knowledge lets the user judge whether it is a real error or a misunderstanding of field-specific practice. When Claude reports that everything checks out, the same knowledge lets the user assess whether the right assumptions were tested.